A new cloud administrator at a logistics firm finds a bucket in the company's own cloud account that keeps receiving data. A colleague says it has something to do with their Claude usage, and he wants to know what it is before he touches it.

In the Claude API, such a bucket is called an External Storage, represented by the `BetaExternalStorage` object. It is a storage bucket in the organization's own cloud account, and Anthropic writes inference data to it from each Workspace it is attached to. A bucket attached to several Workspaces therefore receives data from all of them.

To see how the organization has a bucket recorded, he can call the beta endpoint `GET /v1/organizations/external_storage/{external_storage_id}`, which returns the `BetaExternalStorage` object for that ID. The documented examples send `anthropic-beta: efs-2026-10-01` with the request.